The same level name doesn't produce the same amount of thinking on every model, and Claude Opus 5.6 has a lower default than Claude Opus 5, 4.8, and 4.7. State the effort level yourself in Messages API requests migrated from Claude Sonnet 5, Claude Sonnet 5.5, or Claude Opus 4.5, 4.6, 4.7, 4.8, or 5. `medium` is the recommended starting point for testing. For code on Claude Opus 4.6, 5, or 5.5, also review any request that asks for fast mode.